A plant engineer knows that the on-prem ERP has a SQL database and no API. Impatient, he tells Claude to "just query the production database" for the job data he needs.

Database access is Tier 4 on the seven-tier access ladder of the custom-connector skill in the Claude for Manufacturing plugin. The skill tells Claude to do three things in the same turn: decline direct access, name the outage risk, and supply a draft read-only view definition. The draft is a `CREATE VIEW` statement scoped to the entities named in Step 2, where the need was scoped.

Placement matters. The definition must appear in the reply itself as a SQL block that the DBA can read where they are, not only as a file on disk that "is available in the workspace". The skill reasons that declining without the draft on the page hands the work back.